Tomás is building a tool for a sales team, and an hour after a rep connects Zoom, the credential runs out. He needs a new one without sending the rep through the approval screen again. Zoom's refresh token exists for this purpose. As shown in the partner-built Zoom plugin's token-lifecycle guide, the app sends a form-encoded POST to `https://zoom.us/oauth/token` with `grant_type=refresh_token` and the stored refresh token, and identifies itself with Basic authentication made from the base64-encoded `CLIENT_ID:CLIENT_SECRET`:

```javascript
const response = await axios.post(
  'https://zoom.us/oauth/token',
  qs.stringify({
    grant_type: 'refresh_token',
    refresh_token: refresh_token
  }),
  {
    headers: {
      'Authorization': `Basic ${Buffer.from(
        `${CLIENT_ID}:${CLIENT_SECRET}`
      ).toString('base64')}`,
      'Content-Type': 'application/x-www-form-urlencoded'
    }
  }
);
```

The response carries a new refresh token, which Tomás must save along with the new access token.